# Exam question with model answer: observing and acting on a large page

**Question.** An agent built on `claude-haiku-5-5` and the browser use tool (`browser_toolset_20260801`) works on a long storefront page whose layout shifts as content loads. One panel is drawn on a canvas. Describe how the page should be observed and how elements should be targeted.

**Model answer.** Start with the accessibility tree. For a typical page, a `read_page` call often uses fewer input tokens than a screenshot, and its output is ready to act on because every element carries a reference:

```text
link "Documentation" [ref_1]
link "Pricing" [ref_5]
```

Since this page is large, the read should be narrowed. Two means exist: `filter: "interactive"`, or a container's reference passed as the `ref` parameter of `read_page`. Either returns a focused subtree.

For links and controls that appear in the tree, references are the better target. A pixel position becomes unreliable when content reflows, whereas a reference still points to its element. References also reach controls that a pointer has trouble hitting.

The canvas panel is different, because such content often has no helpful node. There `claude-haiku-5-5` relies on `screenshot` and `zoom` and clicks by coordinate. Cross-origin iframe content, heavily virtualized lists, embedded video, and remote-desktop surfaces call for the same fallback, and the application's executor determines the frame that receives each coordinate.

Screenshots also remain appropriate outside the canvas whenever images, visual layout, or rendering state are what need checking.

**Marking note.** Full credit requires saying that neither style is fixed for a session. The model moves between references and coordinates according to what the page offers, and the developer has two levers on that choice: the prompt and the content the executor sends back.